Participants who consented on an earlier, previously approved form raise a question whenever that form is revised: is new consent needed from them? A determination on this point is required, and the revision itself must have Institutional Review Board (IRB) approval. This commitment is written into each of the two example statements under Statement of Compliance in the NIH/FDA clinical trial protocol template, which Anthropic includes with its clinical-trial-protocol skill.